# Pairing Session: "Why Hasn't My Outcome Been Evaluated?"

Two engineers look at a Claude Managed Agents session (beta, `managed-agents-2026-04-01`) with a defined outcome. The agent has started a workflow run, a server-side execution of a program that spreads work over many agents.

**Ines:** I defined an outcome, and no evaluation has started. The run isn't even active now.

**Tomas:** Has it sent `workflow_run.status_ended`? Evaluation is held while any run is open, and an idle run counts as open just like a running one.

**Ines:** It hasn't. So the evaluation comes when the run ends?

**Tomas:** The turn in which the agent reads the run's result can start one. That same reading can also lead the agent to begin a new run, so check for open runs again. A new open run holds evaluation back too.

**Ines:** Yesterday's session went idle with `retries_exhausted` right after its run ended. I marked it failed.

**Tomas:** That stop reason says the agent's turn failed on an error, because retries ran out or because the error can't be retried, such as a billing failure. It may not be the last word. If the run had ended and the agent hadn't read the result, the server starts a fresh turn with no input from you, and the session returns to `running`.

**Ines:** Then I should have waited for the next idle.

**Tomas:** Yes. In other sessions, a run might still be running when that idle arrives.